**Is there any evidence on whether tight output caps save money for coding agents? My manager wants data before we leave the limit high.**

Anthropic's own coding runs address this. With a tight `max_tokens` cap on the Claude API, a large share of attempts were cut off, and few of those attempts ended up solved. The capped runs did spend less per attempt, but they bought proportionally fewer solves, so cost per solved task did not improve.

The number to show your manager is cost per completed task, since a cut-off attempt still bills the tokens it used. Anthropic's result is directional and not a guarantee for your workload, so confirm it on your own evaluation set by comparing cost per solved task at each cap.